An internal-tools developer has indexed his company's yearly report as numerical vectors. A manager then types a plain English question, and he realizes he has a sentence on one side and arrays of numbers on the other.

In retrieval-augmented generation (RAG), the query must be converted into the same embedding space as the stored documents. An embedding is a vector capturing a text's meaning, and sharing a space is what lets the question be compared with the stored chunks. Step four of the Python RAG flow in the Claude Academy course "Claude with Google Cloud's Vertex AI" passes the question to the very function that embedded the document chunks:

```python
embeddings = generate_embedding(chunks)

user_embedding = generate_embedding("What did the software engineering dept do last year?")
```

The resulting `user_embedding` is what the final step hands to the vector store to find the most relevant chunks.